**Strict tool use: what gets cached**

Strict tool use is switched on by this setting in a tool definition for the Claude Messages API:

```json
"strict": true
```

It runs on the grammar pipeline that structured outputs use, so the retention treatment is identical. Anthropic caches the JSON schema alone, for up to 24 hours since last use, and stores neither your prompts nor Claude's outputs. The zero data retention rating is "Yes (qualified)". HIPAA eligibility applies too, with the warning that protected health information (PHI) must not be included in schema definitions.